Resources and tools are two things an MCP server can expose, and the mcp-builder skill's Node/TypeScript guide (anthropics/skills, for projects already on v1 of the TypeScript SDK) gives each its own role. Resources suit data access with simple URI-based parameters, and they fit data that is relatively static or template-based. Tools suit complex operations that require validation and business logic, as well as operations that have side effects or complex workflows.